The LSEG Financial Analytics Plugin, in Anthropic's `anthropics/financial-services` repository, has commands that refer to MCP (Model Context Protocol) tools by their exact tool name, for example `bond_price` or `interest_rate_curve`. For clarity, the plugin also sorts its tools into 11 categories, each with a placeholder: `~~bond-pricing`, `~~fx-pricing`, `~~ir-curves`, `~~credit-curves`, `~~fx-curves`, `~~options`, `~~swaps`, `~~volatility`, `~~qa`, `~~time-series` and `~~yieldbook`.